About 7% more per solved task, not 100% more, was the premium Anthropic measured for a model priced at double the token rates of the tier beneath it. On that coding subset the pricier model ran at `low` effort and equaled the cheaper model running at its default effort. Rate cards would not have forecast this result. To rank Claude models, a developer replays the application's own traffic through every candidate, the larger model at reduced effort included, and compares them on cost per completed task.